**How can I tell whether I'm on the new Claude Organization settings menu or the old one?**

Look at where the search box is. Open Organization settings in Claude, and if the search box appears at the top of the page, you have the new menu. If search is still inside the menu itself, you are looking at the earlier layout. The new menu applies to Team and Enterprise plans. Either way, the check only tells you about navigation, because the switch leaves your organization's settings, permissions, and saved links exactly as they were.